**I'm hand-building a cURL request to Claude on Amazon Bedrock's `bedrock-runtime` endpoint. I was about to put the model name in the JSON. Is that where it belongs?**

No, the model ID goes in the URL. The path has the form `/model/{model-id}/invoke`, so a call to Claude Opus 5.6 in `us-west-2` targets:

```text
https://bedrock-runtime.us-west-2.amazonaws.com/model/global.anthropic.claude-opus-5-6/invoke
```

The JSON body then carries the API version, the token limit and the conversation, in `anthropic_version`, `max_tokens` and `messages`:

```json
{
  "anthropic_version": "bedrock-2023-05-31",
  "max_tokens": 1024,
  "messages": [{"role": "user", "content": "Hello, world"}]
}
```

Here `global.anthropic.claude-opus-5-6` is an inference profile ID: the routing prefix `global`, a period, and the base model ID. Send the body with the header `content-type: application/json`.